The thing a workload presents to the Claude API reveals where its identity comes from. A service application identity points to Okta. A projected service account token points to a self-managed Kubernetes cluster. A JWT-SVID, which is an ordinary signed JSON Web Token naming an identity of the form `spiffe://<trust-domain>/<path>`, points to SPIRE or another SPIFFE implementation. These three forms differ because the providers differ, yet each is used through the same Claude Platform feature: Workload Identity Federation (WIF).